Two developers disagree over how tightly to limit the coding agents their team is about to adopt. One expects that stricter rules will slow the agents down. The other suspects the reverse and goes looking for a company that has taken a position.

Spotify has taken one. Its view is that firmer guardrails are accelerators, not constraints. Guardrails here are the limits set around the work, and Spotify holds that making them firmer speeds things up. The position comes from a company that built its own background coding agent, Honk, on the Agent SDK.

Niklas Gustavsson, Chief Architect & VP of Engineering at Spotify, presented this view in his Code with Claude session in London, together with Spotify's bets on developer experience for agents. The two developers can watch the recording for his reasons.